The most that Anthropic's small-business plugin allows an output to show about a bank account is the last four digits or the name of the bank. Complete account and routing numbers stay out of every output, whether they belong to the business itself or to someone it pays. This limit is set by the plugin's personal-data file, `small-business/shared/personal-data.md`, in anthropics/knowledge-work-plugins.